**Taking a mod's colors off the Code tab**

To get rid of colors that a Claude Code mod (a plugin that runs code in Claude Code) applied to the Claude Desktop app's Code tab, begin with the mod itself and turn it off. Skipping this step leaves the mod free to apply its colors once more. Then open a new local session in the Code tab and check the result. Colors that survive both steps are cleared by hand: from the Code tab, go to **Settings**, search there for `code appearance`, open what the search finds, and choose **Remove colors**.